**What damage can a stolen connect token do by itself?**

I keep hearing it's harmless because our Claude Enterprise MCP tunnel is encrypted. Is that accurate?

**Answer:** Only partly. The connect token authenticates the tunnel client's outbound connection. Someone who has that token and nothing else can't read your requests, because the TLS session from Anthropic to your proxy protects them. They can, however, divert requests to their own tunnel client, and those requests can fail.

The risk grows if the thief gains a second item. A connect token combined with a setup token, or with the private key of your certificate authority (CA) or server certificate, is enough to impersonate your proxy and read requests. Respond to any possible exposure of the connect token as a leak.